**Briefing: technical plugins in the Claude marketplace**

The Plugins page of the Claude marketplace, at claude.com/marketplace/plugins, opens with one line about what plugins are for: "Bring the tools you already use into every Claude conversation." The page gives a count of 2453 plugins. Three of its listings are aimed at technical work, and each is tied to a named product.

*CrowdSec.* This listing describes itself as an operational skill. It covers four kinds of work on CrowdSec: installing, configuring, operating and debugging. The areas that it names include cscli, LAPI/CAPI, the hub and bouncers.

*CKEditor 5.* This plugin handles installing, configuring and integrating CKEditor 5. Its description covers both the free and the premium offering, and it applies to any JavaScript project.

*Val Town.* The purpose of this plugin is building and deploying on Val Town. It is a bundle of two things: the Val Town MCP server and a set of platform skills. Among the topics of those skills are HTTP vals, cron/intervals and SQLite.

The three descriptions emphasize different tasks. Installation and configuration appear in both the CrowdSec and the CKEditor 5 listings. The CrowdSec description goes on to operation and debugging, while the CKEditor 5 description goes on to integration into a project. The Val Town listing speaks instead of building and deploying, and it says which components come in the package.